A market-research firm keeps tight outbound firewall rules on its servers. It has just switched its web-reading agent to a browser rented from an outside service, and an engineer assumes the firewall still decides where pages can send traffic.

That assumption is wrong. When the browser toolset in the Claude Python and TypeScript SDKs (beta) drives a hosted browser, the provider controls both egress (outbound network traffic) and isolation of the host. The firm's own egress policy has no effect there. The single check the firm still has on the browser's requests is the request hook in the driver, the code that operates the browser for the SDK.

Two actions follow. The engineer should put request filtering in that hook, and should find out what the hosted browser's network can reach. The answer matters for `javascript_exec` too, since a script can send page content to any reachable address.